A lead can be identified in several ways: by a name at a company, a LinkedIn profile URL, an email address, a name with title and company, or only a title and company. Each form appears among the examples of the Apollo plugin's user-invocable enrich-lead skill, whose argument hint reads "[name, company, LinkedIn URL, or email]". The user types the command and then the identifier:

```
/apollo:enrich-lead Tim Zheng at Apollo
/apollo:enrich-lead https://www.linkedin.com/in/timzheng
/apollo:enrich-lead sarah@stripe.com
/apollo:enrich-lead Jane Smith, VP Engineering, Notion
/apollo:enrich-lead CEO of Figma
```